Connecting Claude Code to Asana's V2 MCP server takes a setup done once: register an OAuth app with Asana, then add the server with `claude mcp add`. A user who wants those steps printed for them can run `/asana-setup`, a command shipped in the Asana plugin in anthropics/claude-plugins-official. Someone who already has the app's Client ID can pass it as the optional `[client_id]` argument, and Claude then substitutes it for the placeholder in this part of the command:

```
--client-id YOUR_CLIENT_ID
```